**`experimental-claude-tag-2026-10-21`**

`experimental-claude-tag-2026-10-21` is the `anthropic-beta` header value in Anthropic's example for Create Bundle Domain, the Claude API endpoint that adds a network rule (a Bundle Domain) to a Claude Tag Bundle. The example pairs it with the version header `anthropic-version: 2026-10-21`, so both values carry the same date.

```bash
-H 'anthropic-version: 2026-10-21' \
-H 'anthropic-beta: experimental-claude-tag-2026-10-21'
```

The request these headers belong to is a POST to `/v1/organizations/claude_tag/bundles/{bundle_id}/domains`.